**Is marking a tool result as failed enough?**

*New to tool use with the Claude Messages API. When my tool crashes, I send back a `tool_result` with `status: "failed"` and nothing else. The 400 I get talks about `is_error`, which I never set. What am I missing?*

You're missing a description of the failure. The message "content cannot be empty if `is_error` is true" applies to a result with `is_error: true` and equally to one with `status: "failed"`, the async tools field value for a failed result. Both an absent `content` and an empty one trigger it.

Write what went wrong in `content`, for example "The export timed out before any rows were written." Send text only there, since a failed result rejects other block types.